**I got a nicely formatted answer from `/btw` in Claude Code and want to paste it into my notes with the lists and code blocks intact. Is there a trick?**

Press `c`. On June 4, 2026, Claude Code 2.1.163 gave `/btw` a "c to copy" shortcut, which puts the raw markdown of the answer on your clipboard. Since the copy is the markdown text itself, the formatting is preserved when you paste it somewhere else, such as your notes. You need version 2.1.163 or later for the shortcut, and `claude --version` reports the version you have installed.